Every time the model reopens the same style guide, Wen's writing assistant downloads it again from a remote server. She plans to save copies in the workspace folder, where the model's file-editing tool can also write.

Caching is encouraged by the MCP Skills extension (`io.modelcontextprotocol/skills`), which serves skills (a `SKILL.md` file plus supporting files) from MCP servers. Hosts, the applications that load skills, SHOULD cache verified content on demand. A disk cache MUST meet one of two conditions. Either it prevents modification by the model, its tools, or other users and keeps files immutable, or the host verifies the cached bytes on every access.

A writable folder fails the first condition, so Wen must lock the cache down or recheck the bytes on each use. She also cannot prefill it, because hosts MUST NOT retrieve files ahead of need.